**Q: How do I clear out the old credentials and get `data/` ready again on Docker Compose? Our Claude Enterprise MCP tunnel was compromised, and I plan to reinstall in the same directory.**

Delete `data/` by its full path, which protects other directories with that name. Substitute the install's own directory:

```bash
sudo rm -r /path/to/mcp-tunnel/data
```

If your security team needs evidence, first put one copy in encrypted offline storage. When you set up the new tunnel, run this in your directory instead of the "Prepare the deployment directory" commands:

```bash
sudo install -d -m 0700 -o 65532 -g 65532 data
```

Also change `TUNNEL_ID` and `TUNNEL_DOMAIN` in `.env` before you install. Don't reuse the directory if the old tunnel's banner said "This is a beta tunnel."